**A few people on our Claude Team plan pick "Skip all approvals" for their scheduled tasks. How do I take that option away?**

Open **Organization settings > Capabilities** (https://claude.ai/admin-settings/capabilities) and switch off the setting named **Allow "Skip all approvals" mode**. With it off, users in your organization can no longer choose **Skip all approvals** for scheduled tasks. The same setting also stops them from choosing it for Claude's built-in browser, the browser that runs in the side panel of the Claude desktop app, so one change covers both. A Claude Enterprise organization follows the same steps as a Team organization.